At least one connected tool is required before a daily or weekly activity digest can be generated in Anthropic's Enterprise Search plugin. A user who has connected nothing is meant to receive guidance: an explanation of that requirement and a pointer to their MCP settings, where they can add chat, email, cloud storage or other tools. This handling of the empty case is written into the plugin's digest skill as an instruction to Claude.